A finance analyst reviewing the warehouse bill spots one enormous query. It ran under the Slack assistant's shared account, so the bill alone does not say who prompted it.

Anthropic's data team planned for this in its Claude Tag deployment, the data analytics agent it runs in Slack. Since Claude Tag queries the warehouse as a service account, the team labels every query. Each one carries labels for three things: the surface, the conversation, and the requesting user, with the last included where Slack provides it.

According to the team's August 13, 2026 article, the labels do not enforce anything when the query runs, so they would not have blocked the expensive one. Their value comes afterward, as cost attribution and audit trails. The article's own example is that "you can determine who asked the question that scanned 4 TB after the fact."